**Can the Claude API drop mismatched thinking blocks for me?**

*We keep getting "bound to a different conversation" on Claude Opus 5.6, and honestly I'd rather not write code that walks the history deleting thinking blocks. Is there a switch?*

There is a beta setting for it. The error comes from the history-editing check, which fails thinking blocks produced before the system prompt, tools or an earlier message changed. Resend the request under the beta `thinking-binding-controls-2026-08-01` with `thinking.block_binding.prefix_mismatch_behavior` set to `"drop_block"`:

```
anthropic-beta: thinking-binding-controls-2026-08-01
```

```json
"thinking": {
  "type": "adaptive",
  "block_binding": {"prefix_mismatch_behavior": "drop_block"}
}
```

This replaces manual stripping as a way to recover the request. You need both parts, since the field is rejected without the beta header. The code that edits your history still needs fixing afterward.